**Porting a Python Managed Agents integration to Go and Java. What's in the budget object, and do the names change?**

The session `budget` object in Claude Managed Agents (beta) has two fields. `type` is always `"limit"`. `max_list_cost` is the cap itself, and it holds an `amount` (whole US cents as a string, so `"500"` is $5) and a `currency`. The currency is an uppercase ISO-4217 code, and `USD` is the only one supported.

The casing does change by SDK. In Go and C#, the field is `Budget` and the cap is `MaxListCost`, with `Type`, `Amount` and `Currency` capitalized as well. In Java and PHP, the cap is spelled `maxListCost`.